Archiving and termination are the two events that free a subagent thread's slot in a session on a self-hosted Claude Managed Agents server. A thread that has merely gone idle keeps its slot, so a session can fill up with inactive threads and leave the agent unable to start a new subagent. Each session gets 25 slots unless the operator picks another number between 1 and 4000 in `limits.max_live_subagent_threads` (`CMA_LIMITS__MAX_LIVE_SUBAGENT_THREADS`).